Creating agents, starting sessions and messaging a working agent don't have to go through the `ant` CLI on self-hosted Claude Managed Agents. Your server offers these actions in a browser too. Open a session there, and its page updates while the agent works and accepts a message from you. This interface is the console on your server, and it needs single sign-on.